An app that streams Claude responses needs its own prepared notice for users whose response was refused, such as "This response was stopped. Try rephrasing your message." The details that accompany a refusal are sometimes missing. Specifically, `null` is a possible value for both `category` and `explanation` within the `stop_details` object.